Because jurisdictions differ in their elements and in the wording of their pattern instructions, a stock list of elements can serve only as a baseline and yields to the controlling instruction or statute. That is the status of `references/element-templates.md`, one of three routes for loading elements into a civil chart. The other two are affirmative defenses and custom elements, either user-defined or parsed into numbered form from a pasted statute, jury instruction or count of the complaint. All three make up Step 2 of civil mode in `/claim-chart`, from Anthropic's claude-for-legal repository.